**Giving Nextflow a Singularity cache directory**

After installing Singularity on an HPC (high-performance computing) system, the cache location for Nextflow still has to be configured. The steps are to name the folder with `export NXF_SINGULARITY_CACHEDIR="$HOME/.singularity/cache"`, create it with `mkdir -p $NXF_SINGULARITY_CACHEDIR`, and add the same export line to the shell config:

```bash
echo 'export NXF_SINGULARITY_CACHEDIR="$HOME/.singularity/cache"' >> ~/.bashrc
```

This use of the variable `NXF_SINGULARITY_CACHEDIR` comes from the nextflow-development skill's installation guide in Anthropic's bio-research plugin.